Each time `auth.claude.com` redirects the browser back to your app in Claude Platform OAuth (beta), an `iss` parameter comes along. It is there on all such redirects, including the ones that report an error such as `access_denied` or `server_error`. The parameter comes from RFC 9207, the standard for authorization server issuer identification, which Claude Platform OAuth follows.